**Authenticating requests in a Zoom Scribe proxy**

Injecting the bearer token on each request, with token generation kept in one helper, is a practical pattern according to the Zoom plugin's Scribe samples validation. That reference, which examined Zoom's official scribe-quickstart, names the helper `generateJWT()`. It also notes how the quickstart labels its credentials: the key is `ZOOM_API_KEY` and the secret is `ZOOM_API_SECRET`.